An accounts payable clerk at a manufacturing company receives a bill for Claude every month, and the amount is never the same. He wonders whether something is wrong and whom to ask. His company has a sales-assisted Claude Enterprise plan, and varying amounts are normal on it. Usage on sales-assisted plans is billed monthly in arrears, meaning the invoice comes after the usage has taken place. Each monthly invoice reflects the organization's actual consumption during that billing period, so a busy month produces a larger bill than a quiet one. These usage charges are separate from the seat fee, which is billed annually. When a figure on a usage invoice needs explaining, the person to speak with is the company's Anthropic account manager.